**Q: After amendment-history traces a single clause for me, what kinds of problems is it meant to flag?**

A provision trace is Mode 2 of the amendment-history skill, which belongs to the commercial-legal plugin in Anthropic's claude-for-legal repository. After the current controlling language, the trace includes "Watch items": flags, inconsistencies and open questions, given with section references. The skill names three common checks for the traced provision. One is whether it is subject to, or carved out of, the liability cap. Another is whether its section number shifted across amendments. The third is whether the amendment language conflicts with another provision in the agreement.